Mei, a data engineer, has four kinds of material for a plugin skill: the main instructions, two long background documents, a sample configuration and a small checking script. They are all sitting in one folder, and she wants to sort them properly.

The create-cowork-plugin component schemas in Anthropic's anthropics/knowledge-work-plugins repository lay out a skill directory with a place for each. `SKILL.md` holds the core knowledge and is the required file. `references/` holds detailed docs that are loaded on demand, `examples/` holds working code examples, and `scripts/` holds utility scripts.

```
skill-name/
├── SKILL.md              # Core knowledge (required)
├── references/           # Detailed docs loaded on demand
│   ├── patterns.md
│   └── advanced.md
├── examples/             # Working code examples
│   └── sample-config.json
└── scripts/              # Utility scripts
    └── validate.sh
```

Mei puts her instructions in `SKILL.md`, the background documents in `references/`, the configuration in `examples/` and the script in `scripts/`.